**Side by side: the two MCP error types in Claude Managed Agents**

A Claude Managed Agents (beta) session signals trouble with a Model Context Protocol (MCP) server by emitting `session.error`. Whatever went wrong, the event includes `mcp_server_name`, which identifies the affected server, and `retry_status` (`retryStatus` in the Java and PHP SDKs, `RetryStatus` in C# and Go). The error type separates failures to connect from failures to authenticate.

| What happened | Error type |
| --- | --- |
| Network error | `mcp_connection_failed_error` |
| Timeout | `mcp_connection_failed_error` |
| HTTP failure unrelated to authentication | `mcp_connection_failed_error` |
| Organization turned off the MCP connector | `mcp_connection_failed_error` |
| Server rejected the credential from the attached vault | `mcp_authentication_failed_error` |
| Server required authentication and no matching credential was configured | `mcp_authentication_failed_error` |
| OAuth token refresh failed | `mcp_authentication_failed_error` |

A vault, in the table above, is a registered collection of credentials that the session references by ID. The connector switch is a Claude Console setting for organization admins and is unavailable on Amazon Bedrock.

Neither type dictates a response. Your code decides among three options: blocking further interaction, triggering a credential rotation, or allowing the session to go on without that server's tools. The two pieces of information in the event help with that choice. The error type shows whether credentials are involved at all, which bears on rotation. The `mcp_server_name` shows whose tools are missing, which bears on whether the session is still useful to the person working in it.